**I'm fairly new here and like the Fable models. Where can they control a browser if my choices are bedrock-runtime, Claude Platform on AWS, or Foundry on Azure?**

Pick one of the first two. Claude Fable 5.2, Claude Fable 5.1, and Claude Fable 5 all work with the browser use tool on Amazon Bedrock (bedrock-runtime) and on Claude Platform on AWS, through the Messages API. The browser use tool is what lets Claude navigate, read, and click through webpages in a browser that your application runs. Microsoft Foundry (hosted on Azure) offers the tool too, but it lists no Claude Fable model for it; the seven models listed there come from the Opus, Sonnet, and Haiku families.